A startup founder is arguing with his co-founder about how long it takes to ship a tool that researches people and companies on its own. He wants a real example with a real timeline.

Anthropic's customer case study on Parcha supplies one. Parcha, which sells AI customer due diligence to banks and fintechs, used the Claude Agent SDK to develop a fully agentic open-source intelligence research product in two weeks. Open-source intelligence here means research on businesses and individuals from publicly available material, and the intended users are compliance analysts. The case study describes the product as essentially "Perplexity for AML compliance," where AML stands for anti-money laundering.

The two-week figure applies to that research product. Parcha had already spent two years building with Claude models, and its team had used the Agent SDK for its own engineering workflows, before building it.